**Q: After awaiting a download from the Claude Files API in .NET, I'm left holding a response object rather than file contents. How do I get at the data?**

That is the expected return type. In Anthropic's C# SDK, `client.Files.Download` takes a file ID and gives back an `HttpResponse`, and the contents are in its body. Two methods read it: `ReadAsStream()` returns a `Stream`, and `ReadAsString()` gives you the body as a string.

```csharp
using var download = await client.Files.Download("file_011CNha8iCJcU1wXNR6q4V8w");
await using Stream body = await download.ReadAsStream();
```

Pick the stream when you plan to copy the bytes elsewhere, such as into a local file, and the string when you want the text directly. The `client.Files` calls work without a beta header on SDK 12.41.0 or later.